**We run Claude Opus 4.8 through Amazon Bedrock. Can I flip on fast mode there like our older prototype did with Opus 4.6?**

Not as of the launch. Fast mode, the option for faster output token generation at premium pricing, became available for Claude Opus 4.8 on May 28, 2026 as a research preview on the Claude API only.

Your prototype needs attention too. Fast mode for Claude Opus 4.6 was deprecated that same day, with removal set for approximately 30 days after launch. Anthropic directed users to migrate to fast mode for Claude Opus 4.8 or for Claude Opus 4.7.